Removing an identity provider connection from a parent organization also removes the settings that referenced that connection, and the Compliance API activity feed records the removal as `org_idp_connection_deleted`. Adding a connection to the parent organization shows up as `org_idp_connection_created`. A change to a connection's settings shows up as `org_idp_connection_updated`. Pass these values in `activity_types[]` on `GET /v1/compliance/activities` to review identity provider changes.